# How to control what Claude remembers, reads and keeps (Claude Desktop, 3P)

These steps cover three changes that Claude Desktop v20.3155.1 (2026-12-24) made for third-party (3P) deployments.

**1. Decide on memory.** The release added memory to chats outside projects, including chats that were begun earlier. Claude for Government was the exception. A person can switch it off in Settings, or for one new chat in that chat's + menu. To turn memory outside Code off for everyone, use the Memory switch in Setup or add `mcp__memory` to `disabledBuiltinTools`.

**2. Decide whether Claude may look at other conversations.** One entry in `disabledBuiltinTools`, `mcp__session_info__conversation_search`, became enough to keep Claude from searching, listing, and reading a person's other chats and tasks. A project's main chat can still read its own threads. If your list already has other `mcp__session_info` entries, update all devices before you remove them.

With both restrictions, the setting contains:

```json
"disabledBuiltinTools": [
  "mcp__memory",
  "mcp__session_info__conversation_search"
]
```

**3. Check which retention setting applies.** Most computers that can't run Claude's virtual machine gained tasks, without a shell, and scheduled tasks began to run on them. New conversations on those computers became tasks. As a result, `chatSessionRetentionDays` doesn't delete them. The setting that does is `taskSessionRetentionDays`, also known by its older name `coworkSessionRetentionDays`. If you have only ever set the chat value, set the task value too.